The Apollo.io connector for Claude lists tools for contacts, sequences, and email accounts. In Apollo, contacts are saved people and sequences are multi-step email outreach. The first two tools below concern contacts, the next two concern sequences, and the last concerns email accounts:

```
apollo_create_contacts
apollo_update_contacts
apollo_add_contacts_to_sequence
apollo_remove_contacts_from_sequence
apollo_list_email_accounts
```